**Briefing for First-Time Authors of Claude Skills**

**Subject.** Skills are custom instructions, kept in a SKILL.md file, that extend what Claude can do for specific tasks or domains. The points below come from "How to create Skills," a guide that Anthropic published on November 19, 2025.

**Where to get help.** The skill-creator skill walks authors through building a well-structured skill. It asks clarifying questions, proposes improvements to the description and helps format the instructions properly. Authors can find it in the Skills repository on GitHub or directly via Claude.ai, and the guide calls it particularly valuable for a person's first few skills.

**Why the description deserves attention.** Claude, the guide says, weighs skill descriptions against the user's request to determine which are relevant. The process rests on Claude's understanding of semantic relationships and is not keyword matching. Even so, triggering becomes less accurate when a description is vague.

**How much to put in the file.** Unnecessary content bloats the context window, and the guide tells authors to avoid it. The test it offers is whether a given piece of information must be loaded every time or only under certain conditions.

**How to organize a larger skill.** For a skill that spans several distinct processes or options, the recommended structure is a "menu." SKILL.md lays out what is available and refers to one separate file for each option, using relative paths. Claude opens only the file that bears on the user's task, and the remaining files go unread in that conversation.